**Q: AWS rotated its CA. Will re-running `setup.sh` refresh the RDS certificates in my Claude apps gateway image?**

Re-running alone won't. In the `examples/gateway/aws` bundle, the `Dockerfile` copies the AWS RDS certificate bundle into the image, and `setup.sh` downloads that file only when it is missing. An old copy in the build context simply gets reused.

After an AWS CA rotation, do two things:

1. Delete the RDS certificate bundle from the build context, so that the script downloads it again.
2. Rebuild the image under a new tag.

If you re-run the script on a deployed service, first set `DESIRED_COUNT` to the service's task count, or the count resets to 1.